An SDK secret should never be embedded in a React Native app that uses the Zoom Meeting SDK, and the JWT used for auth should be generated on the backend rather than in the app. Both parts of this warning come from `zoom-meeting-sdk-react-native`, the skill that guides Claude on embedding Zoom meetings in React Native iOS/Android apps, included in the partner-built Zoom plugin in the GitHub repository anthropics/knowledge-work-plugins.